`mcp_servers` and the client-side MCP helpers are two ways to bring Model Context Protocol (MCP) servers to Claude. `mcp_servers` is the Messages API parameter of the MCP connector, which is in beta. It fits when the servers are remote, accessible by URL, and needed only for their tools. The helpers are Anthropic SDK functions that convert between MCP types and Claude API types. They fit when you need local servers, MCP prompts, MCP resources, or more control over the connection with the base SDK.